The README of Anthropic's Claude for Financial Advisors plugin splits the work between Claude and the human advisor. Claude's part is to gather, organize, summarize, compare and present information. The advisor's part is to exercise judgment, make the recommendation and give the advice. The README describes the plugin in these words: "Educational and operational support for advisors; not investment, legal, or tax advice."